`BetaErrorObject` is the type of the nested `error` object inside an errored Message Batch result in the Claude API, meaning a result with `type: "errored"`. It sits within the `BetaErrorResponse` and is one of nine kinds:

- `BetaInvalidRequestErrorObject`
- `BetaAuthenticationErrorObject`
- `BetaBillingErrorObject`
- `BetaPermissionErrorObject`
- `BetaNotFoundErrorObject`
- `BetaRateLimitErrorObject`
- `BetaGatewayTimeoutErrorObject`
- `BetaAPIErrorObject`
- `BetaOverloadedErrorObject`

On a line of the batch's `.jsonl` results file, the path to this object is `result.error.error`.